Life sciences organizations that want to work out how to build, pilot and scale AI in regulated science can take an assessment and download a step-by-step guide from Anthropic. The questionnaire is called the AI Adoption Assessment, and the downloadable guide walks through those three activities of building, piloting and scaling. Both are offered on claude.com, on the page that Anthropic titles the Life sciences AI adoption index.